Sofia, a mobile developer, has a standing project rule that the `legacy` folder is out of scope. Claude follows it in the main conversation. When she has Claude hand off a codebase search or a planning job to one of its built-in helpers, the results include `legacy` anyway.

Those helpers are Claude Code's built-in Explore and Plan agents, and both skip `CLAUDE.md`, the project instructions file, at startup. A rule written only in `CLAUDE.md` is therefore absent when they begin.

The fix is to restate the instruction in the delegating prompt. Sofia can write: "Use the Explore agent to find every login screen, and leave out the `legacy` folder." Custom subagents differ: they load `CLAUDE.md` the same way the main conversation does, unless `omitClaudeMd` is set in their definition.